Staff at a rural district keep signing up for Claude on their own with their work email addresses. The network manager, Dale, would like those addresses to lead to the district's shared setup, and reminders at staff meetings haven't worked.

Dale administers the district's Claude for Teachers organization, a free Claude Enterprise organization for US K-12 schools and districts. Organization settings lets him verify email domains and block personal Claude accounts on them. Verification needs access to the domain's DNS records: he adds the district's email domain, publishes the DNS TXT record that the page shows, and clicks Verify. He then turns on Restrict organization creation, which stops district emails from creating personal Claude accounts. Accounts that already exist on the domain are brought in through a separate step, "Migrate accounts", which opens a 30-day window; accounts whose owners do nothing close at the deadline and are deleted with their data.